`mcpdod.token` holds the IPC bearer token of `mcpdod`, the background connection daemon used by the `mcpdo` command in MCP Inspector v2. The daemon writes the file into its daemon directory at start, with mode `0600`, and removes it at a clean shutdown. In shared mode, the default, the value is a random 256-bit token generated by the `mcpdo` command that started the daemon. Publishing it here lets any `mcpdo` command run by the same user read it.